Claude Mythos 5.2 runs on several platforms for organizations verified through Anthropic's verification programs. In Python, its model ID is set like this:

```python
model = "claude-mythos-5-2"
```

That ID applies on the Claude API, Claude Models on Google Cloud (Anthropic managed), Claude Models on Google Cloud (Google managed), and Claude in Microsoft Foundry, where it runs on Anthropic infrastructure. On Amazon Bedrock, use an inference profile ID such as `global.anthropic.claude-mythos-5-2`.